A small accounting startup fires a reconciliation prompt at 3 a.m. from its own job runner. The developer, Femi, has been prefixing the prompt with "nobody is at the keyboard" so that it isn't taken for live input.

TypeScript Agent SDK v0.3.280 or later lets an application declare a scheduled run, and Claude Code then frames the turn to the model as a scheduled task rather than as live input from the user. Every run needs the declaration, which has two parts.

First, start the session with `CLAUDE_CODE_HOST_SCHEDULED_RUN` set to `1` in the `env` option. Second, send the run's `SDKUserMessage` without `isSynthetic` and with this origin:

```typescript
origin: { kind: "task-notification", subkind: "scheduled-trigger", fireReason: "scheduled" }
```

Claude Code ignores the declaration in a process started without that variable, or in one whose environment carries `CLAUDECODE` or `CLAUDE_CODE_CHILD_SESSION`.